**Q: I expected the Claude API's key listing to show me each full key string. What does it actually show, and how do I tell who a key acts as and where it applies?**

In the example response for List API Keys (`GET /v1/organizations/api_keys`, beta organization reference), the key shows up in shortened form, as a `partial_key_hint` such as `sk-ant-api03-R2D...igAA`. The beginning and end are visible and the middle is elided.

Two nested objects in that example answer your other questions:

```json
{
  "partial_key_hint": "sk-ant-api03-R2D...igAA",
  "principal": {"type": "user_actor", "user_id": "user_01WxYzAbCdEfGhJkMnPqRsTu"},
  "scope": {"type": "workspace", "workspace_id": "wrkspc_01AbCdEfGhJkLmNpQrStUvWx"}
}
```

The `principal` has type `user_actor` and a `user_id` beginning with `user_01`. The `scope` has type `workspace` and a `workspace_id` beginning with `wrkspc_01`.